**Q: We're on a Claude Team plan. Where do I turn on IP allowlisting? I assumed any paid business plan had it.**

A: You won't be able to turn it on with a Team plan, because IP allowlisting for Claude is available for Enterprise plans only. IP allowlisting is the feature that limits access to Claude, through an organization, to a set of approved IP addresses. No plan other than Enterprise includes it. If restricting Claude to approved network locations is a requirement for your company, your organization needs to be on a Claude Enterprise plan first, and then the allowlist can be enabled for that account.